**The `workflows` key and its worker-only list**

`workflows` is the key of a lead's `multiagent_20261001` block in Claude Managed Agents (beta) that configures workflow runs, which handle work with many pieces, such as hundreds of documents. Listing a cheaper worker in its `predefined_agents` and disabling `inline_agents` routes run work to that worker. The Python setting from the research example, where `worker` is the agent on `claude-haiku-5-5`, is:

```python
"workflows": {"type": "enabled",
              "predefined_agents": [worker.id],
              "inline_agents": {"type": "disabled"}}
```

Only the worker's ID appears here. The example's `subagents` list is longer by one entry, `{"type": "self"}`, which stands for a copy of the lead.